Priya runs platform operations at a logistics company, and her spreadsheet of administrative credentials has fallen behind. She knows colleagues have created new admin keys for the Claude organization, but she cannot say when or with what scopes.

The Compliance API activity feed records this. Each time an admin API key is created, `GET /v1/compliance/activities` gains an `admin_api_key_created` activity, and she can filter for that type:

```http
GET /v1/compliance/activities?activity_types[]=admin_api_key_created
```

Every matching record has `admin_api_key_id`, the tagged ID of the created key, and may have `scopes`, an array of strings listing the scopes granted to it. An empty `scopes` array is what legacy non-scoped admin keys show. Priya keeps paging until `has_more` is `false`, because a page can hold fewer than `limit` activities while more remain.